**Post-incident review: a KMS access error while attaching an existing CMEK key**

*Summary.* An engineer on Claude Platform on AWS tried to attach the organization's customer-managed encryption key (CMEK), an AWS KMS key, to a new reporting workspace. The Claude Console returned a KMS access error.

*Background.* The key policy names the workspaces that may use the key. It lists compartment IDs in the `StringEquals` entry, and both service principal statements carry an `aws:SourceArn` array of full workspace ARNs.

*What went right.* The engineer created the reporting workspace without the key first. That order is required when a policy lists workspaces, because a workspace receives its compartment ID and ARN only at creation.

*What went wrong.* The policy edit added the new compartment ID and stopped there. A new workspace has to be added to every list the policy has, so its ARN also belonged in each `aws:SourceArn` array.

*Detection.* Attaching a key makes Claude Platform on AWS test it with one encrypt call and one decrypt call, which is why a policy problem surfaces at that step.

*Fix.* The condition on the encrypt-and-decrypt statement now reads as below, and the `kms:DescribeKey` statement has the same array. Workspaces already attached to the key stay in each list.

```json
"Condition": {
  "StringEquals": {
    "kms:EncryptionContext:anthropic:compartment_uuid": [
      "<EXISTING_COMPARTMENT_UUID>",
      "<REPORTING_COMPARTMENT_UUID>"
    ]
  },
  "ArnLike": {
    "aws:SourceArn": [
      "arn:aws:aws-external-anthropic:<REGION>:<AWS_ACCOUNT_ID>:workspace/<EXISTING_WORKSPACE_ID>",
      "arn:aws:aws-external-anthropic:<REGION>:<AWS_ACCOUNT_ID>:workspace/<REPORTING_WORKSPACE_ID>"
    ]
  }
}
```

*Follow-up.* The team's procedure now has three ordered steps: create the workspace without the key, update each list in the policy, and attach the key last. The attach step carries a note that it can't be undone.